A wine-label copy tool on Claude API version `2023-06-01` upgrades to Claude Opus 4.7. Its saved preset of `temperature` 0.7 now triggers a 400 error. The developer swaps it for `top_p` 1, having read in the field's description that 0.99 or more is allowed, and gets a 400 error again.

On `2023-06-01`, Claude 4.7 and later models and Claude Mythos Preview accept very few sampling values. `temperature` can only be 1, `top_p` can only be 0.99, and `top_k` isn't accepted. Any other value returns a 400 error. On Claude 4.7 and later models that includes a `top_p` of 1, despite the description.

If the preset must carry a field, this one passes:

```json
{"top_p": 0.99}
```

It can't be paired with `temperature`, since a request with both fields also returns a 400 error.